A subtitle translation agency's agent on `claude-fable-5-1` parses API reports about earlier reasoning, and its parser throws an exception on any value it hasn't seen. The developer wants the list of cases to handle.

With the `thinking-binding-controls-2026-08-01` beta header, Claude API responses include `input_transformations`, whose entries describe thinking blocks that were dropped or let through while invalid. Four `type` and `reason` pairs are documented:

| `type` | `reason` | Meaning | Yours to fix |
|---|---|---|---|
| `thinking_dropped` | `prefix_binding_mismatch` | Content before the block changed | Yes |
| `thinking_mismatch_allowed` | `prefix_binding_mismatch` | The same, but Claude read the block and it's billed | Yes |
| `thinking_dropped` | `model_binding_mismatch` | This model can't read the producing model's blocks | No |
| `thinking_dropped` | `organization_binding_mismatch` | Another account produced the block | No |

`thinking_mismatch_allowed` appears only on some models, where `prefix_mismatch_behavior` is unset. For an unrecognized `type` or `reason`, the parser should ignore the entry instead of raising.